**`ClaudeSDKClient.get_mcp_status()`**

`get_mcp_status()` is a public method on `ClaudeSDKClient`, the client class of the Python Claude Agent SDK. It queries the connection status of MCP (Model Context Protocol) servers. Version 0.1.23 added the method so that application code could check server connections without accessing the SDK's private internals.